**Missing packages in a Claude Code plugin that loads from its source folder**

If a plugin lists packages in `package.json` and they never appear in its source folder, check how the plugin loads. Claude Code installs Node.js dependencies into cached copies, but it leaves the source directory untouched for a relative-path plugin that loads in place from a locally added marketplace. Run the install there by hand, or have one of the plugin's hooks place the packages in its persistent data directory, `${CLAUDE_PLUGIN_DATA}`.